Dana organizes a virtual product launch on Zoom Events. Her support team needs to look up the links through which people reach the event, while only her own tool should make new ones or remove old ones. She asks her developer how the permissions divide.

The partner-built Zoom plugin (anthropics/knowledge-work-plugins) keeps a reference of Zoom's classic OAuth scopes, and it separates the two jobs.

`zoom_events_access_links:read` and `zoom_events_access_links:read:admin` view an event's access link. Their APIs are Get event access link and List event access links.

`zoom_events_access_links:write` and `zoom_events_access_links:write:admin` view and manage access links. Their APIs are Create event access link, Update event access and Delete event access link.

The support lookup uses a read scope. Dana's tool, which creates and deletes links, uses a write scope.